**Q: My MCP proposal doesn't change any message contents. It only changes an HTTP status code and what a local server's exit code is. Does that count as "observable"?**

Yes, on both counts. SEP-2484 (created 2026-03-27) defines observable Model Context Protocol behavior as anything a conformant peer can detect through three channels. The first is the messages on the wire. The second is side effects visible at the transport level: HTTP status codes, headers, connection lifecycle and OAuth redirects. The third is side effects visible at the process level for local transports: stdio stream content and exit codes. Your status code falls in the second group and your exit code in the third, so a Standards Track SEP making those changes needs a conformance scenario before it reaches `Final`.